**Q: A colleague says that with the v2 TypeScript SDK I can simply throw inside an MCP tool handler and the model will get my message. True?**

True. With v2 of the MCP TypeScript SDK, a tool handler has two ways to produce a tool error: return a result with `isError: true`, or throw. When it throws, the error's `message` becomes the text of the result.

Since the model reads tool errors, the mcp-builder skill's SDK v2 guide (anthropics/skills repository) says the text should explain how to recover. Its complete example does so for an upstream timeout:

```typescript
throw new Error("The Example API did not respond within 30 seconds. Try again, or narrow the query.");
```

The message states what went wrong and gives two next steps.